**Trading places without buying another seat**

At a construction company, Ben is rotating off a demanding project and Carla is rotating on. All ten of the higher-limit Claude seats are taken, and when the administrator tries to upgrade Carla, a purchase prompt appears. There is no budget for an eleventh.

On a legacy seat-based Claude Enterprise plan with Standard and Premium seats, the "No seat assigned" option makes the trade possible. It removes a member's access temporarily while keeping them in the organization. In Organization settings > Members, using the dropdown under Tier:

1. Set Ben, currently on Premium, to "No seat assigned." One Premium seat becomes free.
2. Set Carla, currently on Standard, to "Premium." She occupies the freed seat.
3. Set Ben to "Standard."

Ben can't use Claude between the first and third steps.